**Code review: the `parallel` function from the Claude Cookbook**

This review covers the Python parallelization sample in "Basic workflows", an Agent Patterns notebook that Anthropic published in the Claude Cookbook on December 19, 2024 alongside samples for prompt chaining and routing.

```python
from concurrent.futures import ThreadPoolExecutor

from util import extract_xml, llm_call

def parallel(prompt: str, inputs: list[str], n_workers: int = 3) -> list[str]:
    """Process multiple inputs concurrently with the same prompt."""
    with ThreadPoolExecutor(max_workers=n_workers) as executor:
        futures = [executor.submit(llm_call, f"{prompt}\nInput: {x}") for x in inputs]
        return [f.result() for f in futures]
```

**Purpose.** Parallelization means spreading independent subtasks over multiple LLMs that work concurrently. The notebook applies it to a stakeholder impact analysis, in which one analysis prompt is run against descriptions of customers, employees, investors and suppliers.

**Imports.** `ThreadPoolExecutor` comes from `concurrent.futures` and supplies the concurrency. The `util` module provides two helpers. `llm_call(prompt)` performs each model call, and `extract_xml(text, tag)` pulls out the content of a named XML tag. Only `llm_call` is needed here, since `extract_xml` serves the notebook's routing function.

**Signature.** The function takes a single prompt and a list of inputs, so every call shares the same instructions. `n_workers` defaults to 3 and is passed to the executor as `max_workers`.

**Results.** One future is submitted per input, and the results are collected by walking the `futures` list, which keeps them in the order of `inputs`. No call receives another call's output, so the inputs must be independent.

**Verdict.** The function shows the concept clearly. It is a sample implementation, like the rest of the notebook's code, and should not be treated as production code.